Claude's Free plan includes chat on web, iOS, Android and Desktop and the ability to create Artifacts. It comes with Claude Design, Claude Docs, Claude Sheets, Claude Slides and Claude Whiteboards. It also lists connectors, creating and editing files with code execution, desktop extensions, incognito chats, memory, skills, user preferences, voice mode and web search. Projects are included with a cap of up to 5.